`slab/` objects in a customer-owned Amazon S3 bucket for Enterprise Frontier Safeguards (EFS, in beta) are deleted by Anthropic on Claude Platform only after everything inside the object has passed its retention period. Anthropic searches each day's objects for deletion candidates, but it does so for a limited number of days. An object still undeleted when that window closes stays, because the setup files include no lifecycle rule that removes it.